**Worked example: APEXSEED and APEXLEAF**

The infringement-triage skill in the ip-legal plugin of Anthropic's claude-for-legal repository includes this sample invocation:

```
/ip-legal:infringement-triage "competitor launched a tool called APEXSEED in class 9 — we have APEXLEAF registered in class 9; likely confusion?"
```

This is a trademark question, so the skill has Claude walk the circuit's confusion test and mark whether each factor favors the senior party, favors the accused or is mixed. The memo does not say that APEXSEED infringes, nor that it is clear. The skill never reaches either conclusion and names that rule its loudest guardrail.

Survey evidence may appear among the recommended next steps as fact development needed before a decision. The triage cannot stand in for it: the skill says it does not replace survey evidence, and it says the same of damages experts and claim construction.

Suppose no matter is active. The memo is then written to the general location, and Claude is told to show the user the path:

```
~/.claude/plugins/config/claude-for-legal/ip-legal/outputs/infringe-<mode>-<subject-slug>-YYYY-MM-DD.md
```

Had matter workspaces been enabled with a matter active, the destination would have been:

```
~/.claude/plugins/config/claude-for-legal/ip-legal/matters/<matter-slug>/outputs/infringe-<mode>-<subject-slug>-YYYY-MM-DD.md
```

Next comes the question of a cease-and-desist letter. Claude is to offer one through `/ip-legal:cease-desist` only when two conditions are met: the flags point toward an assertion, and the posture in the practice profile (the team's recorded enforcement settings) supports it. The offer makes three points. The flag list from the triage will serve as the factual basis, the approval chain from the practice profile will be applied, and the letter won't go anywhere without the approver signing off.